**If I clear the eligibility mark, does ZDR switch off for that customer?**

*I assumed that setting `efs_edc_20261119` to `null` on the user profile works like an off switch for zero data retention.*

It doesn't. On Claude Platform, that mark tells Anthropic you established an end customer's eligibility for zero data retention (ZDR). Taking it away won't stop their requests from going out with ZDR; stopping them is your job. So work in this order: first quit sending that end customer's requests with ZDR, and then update the user profile to remove the mark, using the `platform-efs-attestation-2026-11-05` beta. Skip the removal if the customer also has Enterprise Frontier Safeguards through you.